**Wiring an iOS app to the Zoom Contact Center SDK: two failures on the app side**

The Zoom plugin for Claude is a partner-built plugin in the GitHub repository anthropics/knowledge-work-plugins, intended for planning, building and debugging Zoom integrations. Its contact-center skill contains a troubleshooting page titled "iOS Common Issues." That page covers five problems and pairs each one with a cause and a fix: a service that starts but whose view never appears, a session that breaks when the app moves between background and foreground, a rejoin that fails after the rejoin URL arrives, duplicate or stale channel sessions, and error callback signature drift.

The first two problems both come from a handoff between the app and the SDK.

In the first, the service starts but the user sees nothing. The plugin names two possible causes: the app lacks `fetchUI` handling, or it uses the wrong navigation presentation path. The remedy concerns the returned view controller, the iOS object that manages a screen of the interface. The app must ensure that this view controller is pushed or presented on the main thread.

In the second, the session breaks as the app goes to the background or comes back to the foreground. According to the plugin, this happens because the app's lifecycle callbacks, the notifications of such state changes, are not forwarded to the SDK. The fix is to wire the app delegate's lifecycle methods to `ZoomCCInterface`.

The direction of the handoff differs between the two cases. With the missing view, the app fails to show a view controller that was returned to it. With the broken session, the app fails to pass its own lifecycle events along.